**Is Claude Approvals the thing that asks me "allow this command?" in Claude Code?**

No, those are permission prompts inside a Claude Code session, and they are configured separately. Claude Approvals is a check on GitHub pull requests, and its job is to report who still has to approve a given pull request.

It works from a policy, which is a file kept in your repository. The policy can set how many people have to approve a change to a particular path, and it can set where Claude itself may approve. If you want to control pull request sign-off per path, Approvals is the right feature; it is in public beta on Team and Enterprise plans as part of Claude Ship. To change what Claude Code asks you during a session, adjust your permission settings.